**Where should my error handling hook in for a Claude Managed Agents session? I was planning to switch on the status field.**

Hook into the event stream. Claude Managed Agents reports errors as `session.error` events in the session's stream and has no status value for them. The four statuses are `rescheduling`, `running`, `idle` and `terminated`, so a switch on status has no error case to match. Status gives only indirect hints: `rescheduling` follows a retryable error, and `terminated` can result from an unrecoverable error but equally from normal completion, which you distinguish by fetching the session. Have the code that consumes events watch for `session.error`, and use the status to track where the session is in its lifecycle.